A consultant, Kwame, manages Anthropic setups for three client companies. He wants to line up their limits side by side and needs a key that means the same thing for every client.

In the `anthropic_workspace_rate_limits` data source of the Anthropic Terraform provider (public beta), every group type under `items.group` has a read-only `id`. That covers `batch`, `files`, `model_group`, `skills`, `token_count` and `web_search`. The value is an opaque identifier of the rate-limit group, for example `rlg_01VPTCmyiu5ZLsWkcxYG2pY8`. It is the same in every organization and never changes. The entry's own identifier differs per organization, so it cannot serve as Kwame's shared key. He reads the group ID for each client and matches on it:

```hcl
data "anthropic_workspace_rate_limits" "client" {
  workspace_id = var.workspace_id
  group_type   = "files"
}

output "files_group_ids" {
  value = [for i in data.anthropic_workspace_rate_limits.client.items : i.group.files.id]
}
```